**Blocked tools in Claude for iOS and Android**

Claude for iOS and Claude for Android offer a **Blocked** choice on each of a connector's tools. Blocking the tool that opens an interactive connector's app keeps that app out of your conversations. Select **+** in the message box, select **Connectors**, then select the connector to see its tools, and choose **Blocked** for the one you want off.

The mobile apps list tools without the **Interactive tools** group that claude.ai shows on the web. Note the names of the interactive tools on the web before you block them on a phone.